On his Mac, a developer of a Python aquarium-care advisor relocated all config files long ago by setting `XDG_CONFIG_HOME`. Today he signed in to the Claude API again, yet his app behaves as if it were using last month's login.

Two folders are in play. On Linux and macOS with `XDG_CONFIG_HOME` set, the `ant` CLI writes the profile from `ant auth login` to `$XDG_CONFIG_HOME/anthropic`. The Python, Java, Ruby and PHP SDKs still read `~/.config/anthropic/`, so they find an older login there or none at all. A miss appears as a 401 or a credential error. Windows has a similar gap: the PHP SDK before 1.11.0 reads a different folder from `ant`.

He runs `ant auth status`, copies the `Config dir` value, and sets `ANTHROPIC_CONFIG_DIR` to it for the app.